**Company-injected certificates and Claude Code**

Companies that inject their own certificate cause TLS failures for Claude Code, such as `SELF_SIGNED_CERT_IN_CHAIN`. Node has to be told where the corporate CA bundle is stored, and the setting belongs in the shell profile so that it lasts beyond the current shell. The environment variable for this purpose is `NODE_EXTRA_CA_CERTS`, set to the path of the bundle, as in `export NODE_EXTRA_CA_CERTS=/path/to/company-ca.pem`.